**Q: I'm adapting the claude-quickstarts docker-memory demo for an app with many users. My plan is a separate memory store for each person. Is that the intended approach? And can some sessions be view-only?**

Yes to both. One store per end user is the pattern the demo's README gives. A different `memory_store_id` is a blank slate, and sessions attached to the first store never see it. For view-only sessions, attach the store with `access: read_only` in place of `access: read_write`:

```sh
--resource "{type: memory_store, memory_store_id: $store, access: read_only}"
```

Such a session may read the memories but never write them, because the file tools refuse writes under that mount.